A phrase such as 'query Snowflake' triggers a particular skill in the Deepline plugin on the Claude marketplace. Questions about business analytics, RevOps (revenue operations), go-to-market (GTM) metrics, pipeline, revenue, funnels, customers or a data warehouse are what that skill is meant to answer with Deepline. Its name is deepline-analytics.